Hard-coding 1000 as a shared upper bound for every list call to the Claude Platform Compliance API is unsafe, since ranges are set endpoint by endpoint. When a request exceeds the allowed value, the 400 `invalid_request_error` reveals the maximum for that particular endpoint, as in `limit: Input should be less than or equal to 1000`. The Compliance API reference page for each endpoint gives its constraints on the parameter involved, `limit`.